The `new_value` and `previous_value` fields of the `claude_code_user_marketplaces_updated` activity are withdrawn and never populated. This activity appears in Anthropic's Compliance API feed (`GET /v1/compliance/activities`) when a user's Claude Code plugin marketplace selections are updated on Anthropic servers. Both fields remain in the `ClaudeCodeUserMarketplacesUpdated` schema as optional strings or null, but they hold no data. The activity describes the change through `deleted_all`, `keys_deleted_count` and `keys_written_count`.